**What initial state does each streamed block have?**

*Designing a reducer for Claude API stream events. Do I invent defaults for new content blocks, or does the API give me something to start from?*

The API supplies it. Each `content_block_start` event has a `content_block` field holding an empty shell, and the `content_block_delta` events with the same `index` fill it in. The three shells look like this:

```json
{"type": "text", "text": ""}
{"type": "thinking", "thinking": "", "signature": ""}
{"type":"tool_use","id":"toolu_01T1x1fJ34qAmk2tNTrN7Up6","name":"get_weather","input":{}}
```

Text begins as an empty string. A thinking block begins with both its text and its signature blank. A `tool_use` block is the one with real values up front: `id` and `name` are already set, while `input` is an empty object until the partial JSON deltas supply the arguments.